**Limits on spending and messages by email**

Caps on spending and messages sent by email are two things that reach the customer's view, in addition to an approval page. They appear for customers of any app that has adopted Linked billing, a feature within Claude Platform OAuth, and they go by the names spend caps and emails. The service is in beta as a Beta Service, which means it can change during that period and might not be fit for production.